When Claude edits a file during Claude Tag work in Slack and a risky coding pattern turns up, it can be warned about that pattern during the edit itself. That warning appears only in channels where an Anthropic plugin, off until someone adds it, is switched on. A plugin in Claude Tag is a packaged set of skills that gives Claude instructions for a process. The plugin responsible for these in-edit warnings is **Security Guidance**, which flags problems without preventing Claude from committing or pushing.